A company that already operates an identity provider (IdP) may want Model Context Protocol clients to be authorized through that existing identity infrastructure. An MCP extension was designed for this case, aiming at secure, interoperable authorization of MCP clients in corporate settings. It is described in SEP-990, "Enable enterprise IdP policy controls during MCP OAuth flows", created on 2025-06-04. Protocol changes made after that proposal became Final appear in the current specification and changelog, not in the proposal.